**Q: Files API on the Claude Platform: what changed at general availability?**

Anthropic listed three changes for the Files API when it became generally available on the Claude Platform:

- automatic file expiration
- 5x higher rate limits
- 1 TB of storage per organization

The storage figure is stated per organization. The Files API is the Claude Platform's storage for documents that an agent reads and writes. A developer uploads a PDF or spreadsheet once, references it by ID in later requests instead of re-sending it, and downloads the files the agent creates.